`BetaToolUnion` is the array element type for tools in a beta request made with the Anthropic C# SDK. An array of it is assigned to `Tools` on the beta `MessageCreateParams` that goes to the Claude API through `client.Beta.Messages.Create`:

```csharp
Tools = new BetaToolUnion[] { new BetaSomeTool { ... } },
```

`BetaSomeTool` is a placeholder rather than a real class. The specific beta tool type takes its place, and that type's properties replace the `...`.